Earlier this morning, Hana had Claude investigate venue options for a conference she is organizing, and it returned a long answer with citations. Now she only wants help rewording a two-line invitation. A blue indicator still sits at the bottom of her chat window, and she would like to return to an ordinary conversation.

That blue indicator means Research is on. Research is the feature on paid Claude plans (Pro, Max, Team and Enterprise) in which Claude runs multiple searches and writes a comprehensive, cited answer. To disable it, Hana clicks the blue indicator itself.

Switching it off makes sense for a small task, because research sessions can use up her usage limits faster than standard conversations do. When she needs Research again, she clicks the "+" button at the bottom left of the chat and selects "Research."